**Q: Format of `act.sub` in a Claude Code self-hosted session token? I'm assuming it's always a user ID.**

Not always. In the JWT held in `CLAUDE_CODE_SESSION_ACCESS_TOKEN`, `act.sub` takes one of two forms. When a user created the session, it's that user's Anthropic user ID written as `user:<id>`. When your organization's service identity created the session, it's `agent:<id>`. Self-hosted environments, which are in public beta on Team and Enterprise plans, issue both kinds, so your parser should handle both prefixes.

A wrapper script inside the session can print the value with the runner binary:

```bash
"$CLAUDE_RUNNER_CLAUDE_BIN" self-hosted-runner decode-token | jq -re '.act.sub'
```

That subcommand checks the signature and expiry only, not `iss`, `aud`, or `ccr:role`.